Where should a deployment of Claude Cowork start, how should a pilot be structured, and what are the best practices for scaling the parts that work? These three questions arise when Claude Cowork is brought into a business function. Anthropic addresses them in a guide on claude.com, listed as a 35-minute read, whose title is "Deploying Claude across your organization: How Anthropic uses Cowork".